A real estate software vendor plans three features for its agent portal: video viewings held inside the portal, a built-in customer service desk, and calling from the same screen. The lead architect needs to write down which Zoom Marketplace app type each feature requires.

All three start from the same type. The decision guide in the App Types reference of the partner-built Zoom plugin for Claude, in Anthropic's knowledge-work-plugins repository, recommends a General App plus the matching SDK embed, an embed being an SDK that places Zoom functionality in the developer's app. Embedding Zoom meetings takes a General App with the Meeting SDK embed. Embedding Contact Center takes a General App with the Contact Center SDK embed. Embedding Phone takes a General App with the Phone SDK embed.

The architect assigns the Meeting SDK to viewings, the Contact Center SDK to the service desk and the Phone SDK to calling.